# Annotated terminal session: bringing up host number two

An engineer is joining a second machine to a Claude Enterprise MCP tunnel that already runs with Docker Compose on its first host. Every command runs on the new machine.

She first checks whether the machine already runs a tunnel stack from a directory called `mcp-tunnel`. If it did, she would need another install name, since reusing the name replaces that stack's containers and can overwrite its files. It doesn't, so she creates the directory, taking the real `.env` values from the first host's file:

```bash
mkdir -p mcp-tunnel/config && cd mcp-tunnel
cat > .env <<'EOF'
TUNNEL_ID=tnl_01...
TUNNEL_DOMAIN=abc123.tunnel.anthropic.com
PROXY_IMAGE=us-docker.pkg.dev/anthropic-public-registry/images/tunnel-gateway@<gateway-digest>
TUNNEL_CLIENT_IMAGE=us-docker.pkg.dev/anthropic-public-registry/images/tunnel-client@<client-digest>
EOF
sudo install -d -m 0700 -o 65532 -g 65532 data
```

Four things come over from the first host: `docker-compose.yaml`, `config/`, `data/tls.crt` and `data/tls.key`. She gives the two TLS files owner `65532` and mode `0600`, then deletes the copies that she used for the transfer.

An Owner has given her a connect token named for this host (a Primary Owner could also have done so). She stores it from the deployment directory:

```bash
(
  sudo -v && printf 'Connect token: ' && read -rs TOKEN; echo
  [ -n "$TOKEN" ] && printf %s "$TOKEN" |
    sudo install -m 0400 -o 65532 -g 65532 /dev/stdin data/connect-token &&
    sudo ls -l data/connect-token
)
```

The listing shows the current time and a nonzero size, which is the expected result. She starts the stack:

```bash
docker compose up -d
```

After checking the connection, she tests the tunnel with tool calls. She repeats them until the `mcp-proxy` log on this particular host shows `request completed` with status `200` or `202`.